# Worked example: adding a custom key to an MCP notification

A server that implements Model Context Protocol (MCP) version 2026-07-28 wants to tag its notifications with a batch identifier. Every notification's params (`NotificationParams`) may include `_meta`, typed as `NotificationMetaObject`, and all key naming rules of the base `MetaObject` type apply there. A key is an optional prefix followed by a name. The team tests six candidates.

| Candidate | Verdict |
|---|---|
| `com.example/batch_id` | Valid, and it uses the recommended reverse DNS order. |
| `example.com/batch_id` | Well formed, but implementations SHOULD write `com.example/`. |
| `com.my_team/batch` | Invalid: label interiors allow only letters, digits and hyphens. |
| `com.example/_batch` | Invalid: a non-empty name MUST start and end with `[a-z0-9A-Z]`. |
| `com.mcp.tools/batch` | Reserved for MCP, because the second label is `mcp`. |
| `com.example.mcp/batch.id` | Valid: the second label is `example`, and dots are allowed inside a name. |

The prefix rules also require dot-separated labels ending in a slash, each label opening with a letter and closing with a letter or digit. Names may contain hyphens, underscores and dots internally. A second label of `modelcontextprotocol` reserves a prefix just as `mcp` does, which rules out `io.modelcontextprotocol/`, `org.modelcontextprotocol.api/` and `dev.mcp/`.

The team picks the first candidate. Its notifications are delivered on a stream opened by a `subscriptions/listen` request whose JSON-RPC ID was `42`, so the server MUST also include that ID under `"io.modelcontextprotocol/subscriptionId"`, which the client uses to find the matching subscription:

```json
{
  "_meta": {
    "io.modelcontextprotocol/subscriptionId": 42,
    "com.example/batch_id": "b-1"
  }
}
```

A notification sent outside a subscription stream, such as progress on an in-flight request, would carry no subscription ID.